**Starting from the repository's root**

Because the whole checkout is covered, a session opened in a subfolder is refused, and the user needs to open Claude Code at the repository's root. From there, two routes lead to the same run. One is to ask in ordinary language: "run an attack surface analysis of this repository". The other is to type the slash command that the Claude Security plugin for Claude Code provides for its attack surface analysis:

```
/claude-security:attack-surface-analysis
```